Over several months, teams at a logistics company set Claude up to post recurring digests in Slack and asked it to remember local conventions. Priya, an organization Owner, has lost track of it all and has been asking in each channel, "What do you have running here?"

The **Activity** page in Claude Tag admin settings is where to look. Claude Tag is Claude working in a team's Slack channels, and this page lists three things: scheduled work, memory files, and network events. Priya can look there for the recurring digests under scheduled work and for what Claude has saved under memory files. The page is available to Owners, which is the role she holds. It is not a conversation log, and the individual messages people send Claude do not appear on it.